Anthropic's binder-gauntlet back-tests page gives computed ranges for GRAVY, the mean Kyte–Doolittle hydropathy of a sequence, and for the surface a binder buries against its partner. GRAVY spans −0.90 to 0.04 across all 24 public reference proteins and −0.77 to −0.11 across the 16 marketed or clinical ones. Buried interface on the binder side can be computed only where a complex structure exists. It spans 572 to 1,744 Å² for the 15 such references, and 590 to 1,744 Å² for the 9 of them that are marketed or clinical.